A textbook publisher's exam-bank generator runs on the Claude API under zero data retention (ZDR), one request at a time. Long question sets are already finished across several calls. Now a developer proposes moving the work to the Message Batches API, reasoning that the pause-and-continue mechanism will carry its ZDR status along.

It won't. The mechanism is Resumable Messages, a beta (`anthropic-beta: resumption-2026-10-08`) that pauses a long turn and returns a resumption token for the client to hold. Resumable Messages are eligible for ZDR, subject to the model's own data retention requirements, but that eligibility doesn't transfer to other features. Message Batches aren't eligible for ZDR whether or not Resumable Messages are used, and the same is true of message threads. To stay under ZDR, the generator keeps its resumable turns out of both.